# Troubleshooting: schema validation errors with structured outputs in the Claude Java SDK

The Claude Java SDK builds a JSON schema from the class you give to `outputConfig(Class<T>)`. It checks the schema locally, without sending a request, and the Claude API checks it again remotely on receipt. The point of failure helps narrow the cause.

## Symptom: a validation error for a class that yields no properties

Each class in the schema has to contribute at least one property. Check these causes:

- **The class is empty.** It declares neither fields nor getter methods.
- **Everything visible is ignored.** All `public` members have `@JsonIgnore` on them.
- **Everything is hidden.** By default the SDK reads only `public` fields and `public` getters, so a class made of non-`public` members with no `@JsonProperty` annotation produces nothing.
- **A field is a `Map`.** That type derives to an empty `"properties"` field, which triggers the error.

Both classes here fail:

```java
static class Hidden {
    private String name;                  // no public getter, no @JsonProperty
}

static class Scores {
    public Map<String, String> byPlayer;  // empty "properties"
}
```

To repair `Hidden`, make `name` a `public` field, add a `public` getter, or annotate the field with `@JsonProperty`.

## Symptom: local validation passes, but the API returns an error

Local validation looks for constraint keywords that structured outputs doesn't support. It doesn't examine the values given to those keywords. An unsupported value for `"format"` can therefore get through the local check and fail remotely. Review the values in annotations such as `@Schema(format = "date")` when an error appears only after the request is sent.